**Pre-flight checklist before clicking Test setup for an EFS bucket**

Run through this list before you test customer-owned storage on Amazon S3 for Enterprise Frontier Safeguards (EFS, in beta). The feature keeps Sealed Safety Data in your own bucket, which Anthropic reaches through seven IAM roles. **Test setup** is a button in the Claude Console's **Connect storage** dialog.

**For every setup**

- [ ] You are signed in to the Anthropic organization whose workspaces will use this bucket. The roles accept that organization's ID and no other.
- [ ] You know how the roles were made. A CloudFormation stack or a Terraform apply has already created all of them, so you can skip the rest of this list.

**Only if you chose Your own tooling**

- [ ] There is one role for each ARN listed in the **Create in AWS** step.
- [ ] Each role's name is exactly the name inside its ARN.
- [ ] Each trust policy is a complete copy from the CloudFormation template.
- [ ] The external ID is the only trust policy edit, and it matches the value that **Your own tooling** displays.
- [ ] Permissions for the `transcripts` role came from `TranscriptsRolePolicy`, and those for the `review` role came from `ReviewRolePolicy`.
- [ ] Template references in the permissions now hold your own values, including your region and your KMS key's ARN.
- [ ] Someone has compared every role's permissions and trust policy against the template.

The last box can't be delegated to the Console. **Test setup** reads neither the permissions nor the trust policy of any role, so that comparison is a manual job for whoever built the roles.